Summaries cut short for tool inputs, size and success indicators for tool results, paths standing in for files, and prompts and responses that depend on content-capture settings: this is a thinner view of a session than a Claude Enterprise Compliance API transcript gives. An optional, size-capped setting lets Claude Code add tool result content, and the same kind of setting lets it add file contents. The channel with this profile is OpenTelemetry logging for Cowork and Claude Code.